A back-office tool for small businesses already makes slide decks through Claude. Customers now ask for sales trackers, short reports and invoices, and the developer expects three new integrations.

One Messages API request shape covers them all. Anthropic's pre-built Agent Skills, which add document expertise to Claude, are selected by `skill_id`. Use `"xlsx"` for a spreadsheet such as a quarterly sales tracker, `"docx"` for a Word document such as a 2-page report, and `"pdf"` for a PDF such as an invoice template. Only the ID and the prompt change, and code execution stays enabled. In the Python SDK:

```python
def make_document(skill_id, prompt):
    return client.messages.create(
        model="claude-opus-5-6",
        max_tokens=16000,
        container={
            "skills": [{"type": "anthropic", "skill_id": skill_id, "version": "latest"}]
        },
        messages=[{"role": "user", "content": prompt}],
        tools=[{"type": "code_execution_20260521", "name": "code_execution"}],
    )

response = make_document("pdf", "Generate a PDF invoice template")
```